Visitors at an aquarium kiosk ask things like "when is the penguin feeding?" and wait noticeably before text appears. The kiosk uses Claude Fable 5.2 at `high` effort, and the developer's added line telling it to answer immediately has changed nothing.

Under adaptive thinking, where Claude decides how much reasoning a request needs, an easy query can be answered directly, but the frequency depends on the model. Claude Fable 5.2 and Claude Mythos 5.2 think before almost every reply at `high` effort and above.

The ignored instruction matches Anthropic's testing, in which telling Claude Fable 5.2 to answer directly without deliberating did not stop it from thinking at `medium` effort and above. On this model the control to reach for is the `effort` parameter. Lower the level for the kiosk's requests instead of rewriting the prompt.